**Q: Which parts of Anthropic's Small Business plugin are built only for US rules?**

The plugin's currency and locale rule lists these flows as scoped to the US today:

- `tax-season-organizer` and `/tax-prep` cover US federal estimates and 1099s.
- The opportunity sources in `grant-rfp-writer` are US federal and state portals.
- The onboarding paperwork list in `hiring-screener` consists of US forms.
- The offer letter in `job-post-builder` uses US employment terms and already carries a jurisdiction disclaimer.

For the last three skills, the list names one particular part rather than the whole skill. The rule tells skills to check the business's stored `Country` before running any such country-specific path.